**Reading a Workspace with AWS credentials**

A team authenticating with AWS credentials retrieves a Workspace by signing its curl request with SigV4. The `--aws-sigv4` option names the region and `aws-external-anthropic`, `--user` supplies the key pair, and `x-amz-security-token` carries the session token:

```bash
curl https://aws-external-anthropic.$AWS_REGION.api.aws/v1/organizations/workspaces/$WORKSPACE_ID \
    -H 'anthropic-version: 2026-10-21' \
    --aws-sigv4 "aws:amz:$AWS_REGION:aws-external-anthropic" \
    --user "$AWS_ACCESS_KEY_ID:$AWS_SECRET_ACCESS_KEY" \
    -H "x-amz-security-token: $AWS_SESSION_TOKEN" \
    -H "anthropic-workspace-id: $ANTHROPIC_AWS_WORKSPACE_ID"
```

The URL ends with `$WORKSPACE_ID`, while the `anthropic-workspace-id` header uses a separate variable, `$ANTHROPIC_AWS_WORKSPACE_ID`. This is the Claude Platform on AWS form of the beta Get Workspace endpoint.